Formatting a code file, reviewing code changes and analyzing system architecture are three sample Claude Code slash commands, and each is paired with a different model setting. The first stands for simple, formulaic, low-complexity, frequent or speed-sensitive work and gets `haiku`. The second stands for standard commands with balanced speed and quality and gets `sonnet`. The third stands for complex analysis, architectural decisions, deep code understanding and critical tasks and gets `opus`. The pairings are the plugin-dev frontmatter reference's recommendations for the `model` field.

```yaml
---
description: Review code changes
model: sonnet
---
```